**Q: What should the TLS proxy do with incoming requests to self-hosted Claude Managed Agents on Kubernetes? We plan to upload through the Files API, so I'm mostly wondering about size.**

Start by accepting request bodies up to 32 MiB. That's the baseline, and since you use the Files API, you need to set higher limits for uploads.

Size isn't the only rule on the request side. The load balancer or ingress in front of the `cma-server` Service has to forward request paths and headers unchanged, so remove any rewriting. Look at its retry behavior too: once a server has accepted a `POST`, the proxy must never send that request again.